**An answer failed for saying more than the reference**

One response in the recorded evaluation of Anthropic's Claude Cookbook RAG (retrieval augmented generation) guide, dated July 2, 2024, correctly mentioned claude.ai and the web Console and still failed. It had also suggested making API calls by following the Quickstart guide, which the reference answer did not confirm. Elsewhere in the same run, additions such as a mention of VoyageAI were excused as supplementary. Both verdicts came from Claude 3.5 Sonnet, an example of uneven handling of extra detail by an LLM judge.